Code ported from `Anthropic\Client` to a cloud client may need its tool handling and structured output rewritten. If it calls `$client->beta->messages->toolRunner()`, the replacement is the manual tool loop. If it passes `StructuredOutputModel` classes, the replacement is a raw schema. This applies, through at least Anthropic PHP SDK 1.22.0, to the clients that have no `->beta` and do not take those classes: the Amazon Bedrock `MantleClient` and the Microsoft `Foundry\Client`.